**Q: I'm new to Claude Code cloud sessions. I put `go.example.com` in Allowed domains and added the `GOPRIVATE` line to the setup script, then retried `go get` in the session I already had open. Still failing. What did I miss?**

Two things are worth checking in your Anthropic-hosted environment with **Limited** network access.

First, find out where the module's code is stored. The host in the import path, such as `go.example.com`, isn't always the host that holds the code. When the code is on another host, that second host needs its own entry in the **Allowed domains** field.

Second, retrying in the open session isn't the right step. Start a new session so that the updated setup script runs, and then try the download again.